**Q:** I assumed the end-of-course quiz in Claude Academy's AI Fluency for pK–12 Educators would only be about all the good things AI can do for teachers. Should I just review the benefits?

**A:** Reviewing only the benefits would leave gaps. The final quiz of AI Fluency for pK–12 Educators returns to two foundational topics: what AI Fluency means, and where generative AI falls short. So be ready to explain the idea of AI Fluency itself and to recognize the shortcomings of generative AI. The same 8-question quiz also covers the 4Ds in classroom and school scenarios and how to protect student data when using AI tools, and you need 80% or higher to pass.